The Cowork page in Settings was removed in Claude Desktop v19.9903.0 (2026-12-10), for third-party (3P) deployments. Its settings moved under Desktop app, and Global instructions moved to Your Claude. The same release also removed the Quick task button, the "Open as quick task" option, and its keyboard shortcut.